The head librarian wants to see, with her own eyes, what the library's reading-recommendation agent has saved about genres and series order, and to fix a few entries. The developer expected to build an admin screen first.

If the agent uses a memory store, the beta Claude Managed Agents feature for cross-session recall, the contents are already open to people. A memory store is a collection of text documents optimized for Claude and scoped to a workspace. Each document is called a memory and is addressed by a path, such as `/formatting_standards.md`. Memories can be read and edited directly through the API or the Claude Console, which allows tuning, importing and exporting. The wrong series order can be corrected in the Claude Console, while the developer can use the API to import curated reading notes or export what the agent has written.